The shared budget of a multiagent Claude Managed Agents session covers all threads, and per-thread caps do not exist. Each thread's consumption is priced at its own served model, and threads pause independently of one another. A pending tool ask outranks the cap: with one thread at `requires_action` and another at `budget_reached`, the session level reports `requires_action`. The ask is answered as usual, because settle events such as `user.tool_confirmation`, which resolve work in progress, are not blocked.